**Cleaning up volumes of sessions nobody archives**

Sessions left unarchived in a Kubernetes install of self-hosted Claude Managed Agents keep their `/workspace` volumes by default, because age-based cleanup ships turned off. Enabling it allows the dispatcher to remove a volume when the session's sandbox has stayed stopped for a chosen number of days. Should that session resume, its new sandbox gets fresh clones of its repositories and none of its other files. The number of days is set in `cma-values.yaml` through `dispatcher.retentionDays`, shown here at its default:

```yaml
dispatcher:
  retentionDays: 0   # off
```